**Using a network share with Claude Code on macOS or Linux**

Mount the share at a local path, then add that path as the working directory. This is the route on macOS and Linux because Claude Code, from v2.1.257, doesn't add network paths as working directories. There may also be a leftover entry to clean up: when a settings file still holds the network path, delete it from that file's `permissions.additionalDirectories`.